**I'm new to security research and a bit nervous about reporting things to big companies. Does Anthropic say anything about how it views people who look for flaws, for example in its claude-code-playground repository?**

Yes, the security policy of anthropics/claude-code-playground addresses this directly. It states: "We appreciate the work of security researchers acting in good faith in identifying and reporting potential vulnerabilities." The appreciation is expressed for good-faith work, and it covers both finding and reporting potential problems. The policy also says that the security of Anthropic's systems and user data is Anthropic's top priority. For a validated vulnerability, it asks that you use the HackerOne submission form and not a public issue.